**Q: I'm new here and not an admin. I keep seeing coworkers ask Claude for things in our Slack channel. Am I allowed to do that too, or is it only for whoever set it up?**

You can do it too. With Claude Tag, the Slack integration available on Team and Enterprise plans, anyone in a channel can tag `@Claude` into a thread and assign it a task. Mention `@Claude` in the thread where the work is being discussed and say what you want done. Admins configure the access that `@Claude` has, since it runs as your organization's shared identity, but handing it a task is open to everyone in the channel.